Thinking, the Claude Platform feature that lets Claude reason through a problem before answering, has stable status on these platforms: the Claude API, Amazon Bedrock, Amazon Bedrock (bedrock-runtime), Claude Platform on AWS, Claude Models on Google Cloud in both the Anthropic managed and Google managed forms, and Microsoft Foundry. The feature is eligible for zero data retention (ZDR), though restrictions apply to Covered Models.